**Q: Some reps in my Claude hillclimb errored out. For the average on my own results page, do I count those as zero or just pool whatever succeeded?**

Neither. Follow the report builder so that your page agrees with `report.html`: average each case over its status-ok reps (the repeated attempts that completed normally), then average those case means.

Suppose case A scored 1, 1, 0, and case B scored 0 once and errored twice. The case means are 2/3 and 0, so the variant's mean is about 0.33, each case weighing equally. Pooling the four good reps would give 0.5, which disagrees with the report. Show the count of errored and truncated attempts beside the mean, never inside it.